**Q: An agent we archived isn't showing up in `anthropic_beta_bedrock_agents`. I'm guessing archived agents are skipped unless I ask for them?**

Your guess is right. The `anthropic_beta_bedrock_agents` data source in the Anthropic Terraform provider, which is in public beta, has an optional Boolean argument called `include_archived`. It includes archived agents in the results, and it defaults to false, so archived agents stay out of `items` until you turn it on:

```hcl
data "anthropic_beta_bedrock_agents" "with_archived" {
  include_archived = true
}
```

Once archived agents are in the list, you can tell them apart by each item's `archived_at` attribute, which holds when the agent was archived and is null for an agent that is not archived.